A software-testing vendor prototyped an agent on the Claude API that clicks through desktop apps and websites. Its largest customer runs everything on Google Cloud, and the lead developer worries that the tool definitions will need a rewrite there, or that the chosen model won't be supported.

The agent relies on two toolsets: computer use (`computer_toolset_20260801`) and browser use (`browser_toolset_20260801`), which drives a browser that the application hosts. They became available on the Claude API on August 19, 2026, and on Google Cloud a day later, on August 20.

Both releases named the same five models: Claude Fable 5, Claude Mythos 5, Claude Opus 5, Claude Sonnet 5, and Claude Opus 4.8. Requests on Google Cloud use the same `tools` entries as on the Claude API. If the prototype runs on Claude Sonnet 5, for example, its `tools` entries carry over to the customer's deployment as written.